**Batch attributes on `anthropic.messages.batches.<method>`**

Spans named `anthropic.messages.batches.<method>`, which the Anthropic SDK and the Claude API emit in OpenTelemetry for Message Batches API requests, have two batch attributes. `anthropic.message.batch.id` is a `string` with the ID of the batch that the method acts on, or of the new batch for `create`. It is absent on `list` and on a failed `create`. `anthropic.message.batch.request_count` is an `int`, present only on `create`, that counts the items in the `requests` array.